Size, tab, path: entries such as `4.0K\t/memories` form a directory listing that reaches up to 2 levels deep and skips hidden items and `node_modules`. Line number, tab, text: these rows form a file's contents, placed under a header naming the path.

```text
Here's the content of /memories/customer_service_guidelines.xml with line numbers:
     1\t<guidelines>
     2\t<addressing_customers>
```

An application returns the first layout for a directory and the second for a file in the example responses to `view`, a command of the Claude API memory tool for Claude 4 and later models.